**Q: The Console's app creation form has a "What the app can do" section. Which option matters for Linked billing?**

Make sure that **Bill and link to organizations** is selected. That choice grants your OAuth app the `billing:attribution` scope, and this scope is the permission that lets the app bill your customers. Billing customers is the purpose of Linked billing, a Claude API beta in which customers pay for your product's Claude usage through their own Claude organizations.

You reach the option after clicking **Create** on the OAuth apps page of the Claude Console and entering the app's name and redirect URI. Check the selection before you accept the terms and click **Continue**.